A consultant who advises family-owned companies is deciding which AI use to demonstrate first. She guesses that clients mostly want help winning new customers, but she would like evidence.

Anthropic asked registrants for its Claude SMB Tour, a set of free small business workshops, what they wanted AI to do. About two-thirds of the requests were about running the business, and about a third were about growing it. Outside of marketing work, reporting was the single most common use case. Lina Ochman, Anthropic's Head of U.S. SMB, reported these results on September 10, 2026, and said registrants described important operational jobs. Her examples included pulling numbers from three systems into the Monday report and turning an afternoon discovery call into a new business proposal.